A site reliability engineer named Tomás has to pick past outages for testing his team's newly drafted triage playbooks. He is unsure how many to use, and his team has rarely had an incident bad enough to wake anyone.

Phase 3 (Validate) of the `oncall-setup` skill in Anthropic's oncall-kit repository sets the rule. It tells Claude to hold out 5–10 resolved incidents that were not used in Phase 1, the step that mines incident history into draft playbooks, because the goal is to test on cases the playbooks weren't built from. If history is thin, Claude uses the most recent incidents and says so. The holdouts should span the failure classes and include page-severity incidents where they exist. If Tomás's team has none, the results file must state that the paging dimension is untested.